A sports-highlights captioner gets 429 errors from the Claude API during big matches. Its developer tries a trick in the Go SDK: send half the requests with one inference geography setting and half with another, hoping each value has a separate allowance. The errors don't change.

Claude API rate limits are shared across every `inference_geo` value. A request with `inference_geo: "us"` and one with `inference_geo: "global"` both draw from a single rate limit pool. The field is named `InferenceGeo` in Go and C#, and `inferenceGeo` in Java and PHP, and the pooling is the same.

The developer should add both streams together when comparing traffic with the limits on requests, input tokens, and output tokens per minute. For input-heavy load, prompt caching helps, as cache reads don't count toward default input token limits.